**How the claude-for-msft-365-install debug command approaches a broken deployment**

The claude-for-msft-365-install plugin, kept in Anthropic's anthropics/financial-services repository on GitHub, is admin tooling for pointing the Claude for Office add-in at an organization's own cloud (Vertex AI, Bedrock or an LLM gateway) instead of Anthropic's API. Its `debug` command, defined in `commands/debug.md`, has Claude help an enterprise admin work out why a deployed add-in is misbehaving.

Diagnosis begins with a question. Claude asks the admin what is wrong and then routes by symptom. Six symptoms are covered: users still seeing old config after a manifest update, a "Connection failed" message, an add-in that does not appear in Excel or PowerPoint, a wish to test a manifest locally by sideloading it, a sign-in popup that fails or loops (routed to admin consent), and a need to see the browser console.

One piece of evidence outranks the routing. When the admin has the text produced by the **Copy error details** button on the connect-failed screen, Claude always starts there. That paste names the provider and the build SHA, gives a friendly message, lists the values actually sent under `Request:`, lists the values the deployed manifest carries under `Manifest params:`, and ends with the SDK or HTTP error under `Raw error:`.

The paste can also reveal staleness. Its `m` key under `Manifest params:` is the version tag, and a value below the last upload means the user is on an old manifest. Two caches can cause that. The service cache runs from M365 Admin Center through Exchange Online to the client and takes up to 72 hours for updates, 24 hours for fresh deploys; the remedies are waiting or redeploying with a fresh `<Id>`. The client cache, the Office app's Wef folder on each machine, lasts until app restart, sometimes longer, and is cleared by removing the cached manifests.